**Keeping only Opus 5.5 at high effort**

To have Opus 5.5 run at `high` effort in Claude Code while the rest of your models stay at whatever saved or default level they already have, store the level against that one model. Nest `"effortLevel": "high"` under the name `claude-opus-5-5`, and put that entry in the `modelSettings` key of `settings.json`:

```json
{"modelSettings": {"claude-opus-5-5": {"effortLevel": "high"}}}
```